`Paginate()` is the method on an Anthropic C# SDK list page, such as `ModelListPage`, that iterates over results from every page. It is consumed with `await foreach`. By contrast, the page's `Items` property contains a single page of results. This code goes through the whole Claude API model list:

```csharp
var page = await client.Models.List();
await foreach (var m in page.Paginate())
{
    Console.WriteLine(m);
}
```